**Running an MCP server locally and stopping on a missing key**

If the required API key variable, `EXAMPLE_API_KEY`, is not set, the example server prints an error and calls `process.exit(1)`. Both startup functions, stdio and HTTP, perform this check before anything else. For local use the server then connects over stdio:

```typescript
const transport = new StdioServerTransport();
await server.connect(transport);
```

Status messages such as "MCP server running via stdio" are written with `console.error`. This local path is the `runStdio` function in the complete example of Anthropic's Node/TypeScript MCP Server Implementation Guide (mcp-builder skill), intended only for existing SDK v1 projects.